**When dropping the credit token is the way forward**

A message-thread token that was already used, a retry sent from a sandbox with limited networking, and a token that was altered or cut off have one remedy in common: send the request again without the token. In fallback credit, a Claude Platform beta for retrying refusals on another model, these cases appear as the 400 errors `has already been redeemed; retry without it`, `cannot be redeemed from a sandbox with restricted network access; retry without it`, and `invalid or malformed`. Only the altered token offers another route, which is to resend it exactly as the refusal delivered it.